An employee-handbook generator used `while True` to keep fetching the rest of a long draft, and nobody could say when it would quit. With Resumable Messages (beta), where a paused turn continues through a resumption token, the loop needs two exits. It ends when `stop_details` has no `available` token, or when the application hits a limit of its own. The second exit matters because a turn can pause many times, and every request served is billed.

This Python SDK loop for Claude Opus 5.6 has both:

```python
import anthropic

client = anthropic.Anthropic()
MAX_REQUESTS = 6  # the application's own limit
user = {"role": "user", "content": "Write a complete employee handbook."}
blocks = []
request_resumption = {"type": "enabled"}

for _ in range(MAX_REQUESTS):
    messages = [user]
    if blocks:
        messages.append({"role": "assistant", "content": blocks})
    with client.beta.messages.stream(
        model="claude-opus-5-6",
        max_tokens=32768,
        messages=messages,
        resumption=request_resumption,
        betas=["resumption-2026-10-08"],
    ) as stream:
        response = stream.get_final_message()

    resumption = None
    if details := response.stop_details:
        match details.type:
            case "max_tokens" | "server_timeout" | "pause_turn":
                resumption = details.resumption
    if not (resumption and resumption.type == "available"):
        break
    blocks.extend(response.content)
    request_resumption = {"type": "enabled", "token": resumption.token}
```